New people cannot sign in to a Claude for Government tenant unless something decides which organization they join, because the product has neither a default organization nor a fallback. Someone without an account who matches nothing is turned away. The instruction that makes the decision pairs a condition with a target organization and is called a routing rule. If the Identity and access page shows a banner reporting that no routing rules are configured, every new person is blocked until a tenant administrator adds at least one.